An associate at a small research shop has one afternoon to value a company that her team is about to cover for the first time. She is tempted to ask Claude for the valuation straight away and build the projections later.

The initiating-coverage skill, part of the equity-research vertical plugin in Anthropic's financial-services GitHub repository, is written to prevent that shortcut. The skill builds a first-time equity research report in five tasks, each with strict prerequisites, and it instructs Claude: "Always verify inputs before starting a task." It gives three reasons. Running a task without its required inputs wastes time on incomplete work, produces low-quality outputs and requires rework. In her case, valuation is Task 3, so Claude is told to check first that the financial model from Task 2 exists and is accessible.